**Q: My MCP client runs in a browser, but it's served from localhost. When it registers dynamically, is it "web" or "native"?**

Use `application_type: "native"`. For Dynamic Client Registration, the Model Context Protocol (MCP) specification, revision `2026-07-28`, sorts clients into two groups:

- Native applications SHOULD use `application_type: "native"`. This group covers desktop applications, mobile apps, CLI tools, and locally-hosted web applications accessed via `localhost`.
- Web applications SHOULD use `application_type: "web"`. These are remote browser-based applications served from a non-local host.

Running in a browser therefore does not make your client `"web"`, because it is hosted locally. The value matters because authorization servers that support OpenID Connect may constrain redirect URIs by application type. Dynamic Client Registration is deprecated as of protocol version `2026-07-28`, and new implementations should use Client ID Metadata Documents.